Fiona Fung's Code with Claude session on running an AI-native engineering organization comes with a description that makes one central argument. It concerns the point at which agentic coding stops being an individual's tool and becomes the default across a whole organization. At that point, the description says, "the tool isn't the hard part...your processes are." Fung is Director of Engineering for Claude Code.